**Q: My friend says an API key is basically just an ID string, so it's no big deal if someone else sees it. Is that right for the Claude API?**

No. A Claude API key works as a digital key to your Claude Console account. A credit card number is the closer comparison: whoever gets hold of your key and uses it runs up charges that are billed to you.

Leaks are often accidents. Among the most common causes are developers committing a plaintext key to a public GitHub repository without noticing, or typing the key into a third-party tool. Either slip can give strangers unauthorized access to the account behind the key and open it to abuse.